**Q: Is there anything cryptographic behind Access Transparency events, or do I simply trust what the Compliance API returns?**

There is: your organization's transparency log, currently in beta. It is an append-only, signed record of your Access Transparency events, the entries that document access to your covered Claude content by Anthropic personnel. The log comes with inclusion and consistency proofs that you check on your own infrastructure, independently of Anthropic's serving systems. Verifying those proofs is how you confirm that the record has not been altered. One boundary applies: the events committed to the log are those recorded after your organization's transparency log is created.